**MCP restrictions that cover subagent frontmatter**

Claude Code applies the main session's MCP restrictions to servers declared in a subagent's frontmatter as well. The restrictions are:

- `--strict-mcp-config` and `--bare`
- Enterprise managed MCP configuration
- The `allowedMcpServers` and `deniedMcpServers` policies

A server blocked by any of them is skipped, and Claude Code shows a warning naming the blocked servers. One exception exists: `--strict-mcp-config` doesn't filter servers passed inline via `--agents` or the SDK `agents` option.